`type: "tool_result"` marks the content block that hands a tool's output to Claude in the Messages API. Alongside `type`, the block has `tool_use_id`, which repeats the `id` of Claude's tool call, and `content`, which can be a plain string. The block belongs in a message whose role is `user`.

```json
{
  "role": "user",
  "content": [
    {
      "type": "tool_result",
      "tool_use_id": "toolu_01T1x1fJ34qAmk2tNTrN7Up6",
      "content": "Morning fog, then sun. High of 64°F, wind 15 mph."
    }
  ]
}
```